**`stdout` and `stderr` on `BashOutput` (TypeScript Agent SDK)**

`BashOutput`, the result type of the `Bash` tool in the TypeScript Agent SDK, has string fields named `stdout` and `stderr`, and they do not map one-to-one onto the command's streams. `stdout` carries the command's stdout and its stderr, merged into one interleaved stream. `stderr` carries notices that the tool itself adds, such as a shell working-directory reset. The command's own stderr is not in that field.

```typescript
type BashOutput = {
  stdout: string; // command stdout + stderr, interleaved
  stderr: string; // notices from the tool
  // other fields omitted
};
```